The **Breakdown** tab (beta) is reached through the Claude government organization admin portal. Go to **Usage > Analytics**, then select **Breakdown**, which appears next to **Overview**. Once it is open, an organization owner can choose a date range and view usage and estimated spend by member, product, or model.